**Comparison: deliberate failures in the Anthropic TypeScript SDK**

The CLAUDE.md file of anthropic-sdk-typescript describes several places where the SDK fails on purpose, and one where an old name keeps working. Platform clients, named in two rows, are the separately released packages for AWS, Bedrock, Foundry, Google Cloud and Vertex.

| Situation | What the SDK does |
|---|---|
| Code uses `toolUseBlock` | It is kept as a `@deprecated` alias for `toolUse` |
| `unrestrictedPaths` is passed to the environment worker | It throws |
| A value export of a hand-written browser shim is used | It throws `<exportName> requires Node.js or a Node-compatible runtime` |
| A resource that the platform doesn't serve is read on a platform client | The getter throws |
| A platform client receives a first-party credential option it doesn't authenticate with | The option is rejected |

The first two rows show different treatments of older API surface. `toolUseBlock` survives as an alias, while `unrestrictedPaths` throws because its old behavior can't be honored at all.

The browser row comes with work for contributors. Any new Node-only subpath has to be entered in the `browser` field and in the hardcoded list in `scripts/utils/postprocess-files.cjs`, and it needs runtime and type-level parity tests like `tests/tools/node-browser-stub.test.ts`.

The credential row rests on `rejectUnsupportedCredentials` from `src/internal/utils/values.ts`. Each platform constructor starts with it and names the accepted options, which leaves a new option rejected until that client opts in. Copies are checked too, because the base `withOptions` runs the constructor again. The client's own `withOptions` override is what carries its state, kept in private fields, into those copies.